Out of 21 test rows, 17 PASS and 4 ship-as-is: those are the validation results a Claude Code plugin's listing reports for its Spark connector skills. The listing describes the testing as live validation on the workbench cluster named `tpcds`, with Spark 3.5.0. The plugin that was tested is Oracle AI Data Platform Workbench Spark Connectors.